Server-side fallback and client-side fallback are two Claude Platform options for handling a refused request, and each applies fallback credit on your behalf. Fallback credit is the Messages API beta that bills a retry on another model as if the conversation had been there from the start. Redeeming its token by hand suits retries that you write yourself. An application with no custom retry logic should pick one of the two fallback options instead and receive the same credit without passing the token in its own code.